`MAX_TURNS = 10` is the cap in Anthropic's example of a manual loop over the browser toolset, in beta in the Claude Python and TypeScript SDKs. It limits the loop to ten passes. Every pass calls `client.beta.messages.create` and appends `response.content` as an assistant message. If the response holds no calls for the toolset, the loop breaks. Otherwise it goes through the calls in order, running each one or skipping it after a failure, and appends all the results together as a single user message.

```python
messages.append({"role": "assistant", "content": response.content})
# ...run or skip each call, collecting results...
messages.append({"role": "user", "content": results})
```